After running a new regulation against the policy library, a junior compliance officer finds that nearly every tracker entry says the policy already covers the requirement. She is relieved, but her manager is suspicious.

The manager has reason to be. In the gap-surfacer skill of the regulatory-legal plugin in Anthropic's claude-for-legal repository, `gap_type: "none"` means the policy already covers the requirement. Such entries are logged for the audit trail only and get no auto-reminder. The skill says they should be rare, and it warns that if most entries are `none`, the diff is probably running against the wrong policy. Before reporting good news, she should check which policy the comparison was run against.